A software company has just hired Marcus to lead demand generation. His first week is spent moving between Google Ads, LinkedIn Ads, an analytics dashboard and several content channels, and he would like Claude to be able to reach those systems instead of relying on figures he pastes in.

The Toffu plugin, found on the Claude marketplace, is meant for this. According to its listing, Toffu connects Claude to a company's marketing stack, meaning the set of systems its marketing runs on. The listing names four parts: ad accounts, analytics, content channels and marketing memory. For ad accounts it names Google Ads, Meta Ads and LinkedIn Ads, and adds "and others." Both of Marcus's ad platforms are therefore named, and analytics and content channels are among the categories that Toffu says it connects.